**Q: We inherited a codebase with three older Claude models hardcoded in it. Which of them are still active? I only found a status line for Sonnet 5.**

The Claude Platform "Model deprecations" page answers this for all three at once: https://platform.claude.com/docs/en/about-claude/model-deprecations. It gives the lifecycle status of every Claude model, so it isn't limited to Claude Sonnet 5 or to any one family. Lifecycle status tells you where a model currently stands; Claude Sonnet 5, for example, is "Active (legacy)", meaning it is still available although Claude Sonnet 5.6 is now the current Sonnet model. Take the list of models from your code and look each one up there.